Placement of an on-demand `compaction` block (Claude API beta `compact-2026-09-04`) allows two forms, and the API accepts either. The summary block can be an `assistant` message by itself at the head of the history, or it can be the opening content block of the first kept message, which is the first message left unsummarized. The forms differ in tooling: `prefix_diff.py`, the script that compares captured requests during a preserved-thinking migration, checks the kept turns only when the block is a separate message.